Cost per task, as Anthropic reports it for DeepResearch Bench II research runs, is the model's token usage priced at list rates. The search and fetch tools were hosted by the evaluation harness and added no charges. Taken over all 50 tasks and every attempt, then averaged across three runs on November 3, 2026, the figure was $1.11 USD for Claude Sonnet 5.5 at `high` effort and $1.61 USD for Claude Opus 5.5 at `medium`. Claude Fable 5.1 cost $3.55 USD at `low`, $4.44 USD at `medium`, and $5.69 USD at `high`.